# In-flight work when a Claude Code session moves to the background

A background session is a full Claude Code conversation that keeps running with no terminal attached. Agent view, the research-preview screen opened with `claude agents`, lists these sessions. Running `/background` (alias `/bg`) or pressing `←` sends the current conversation there. Any background work in progress at that moment meets one of three outcomes.

**It carries over.** Running background shell commands, backgrounded subagents, and tasks scheduled with `/loop` keep going in the background session. An MCP task on a remote server can also carry over. A subagent travels as a unit with everything it started, so it makes the move only when all of that work can move.

**It continues only after a relaunch.** A running dynamic workflow resumes only when Claude relaunches it inside the background session, and Claude Code can ask for your approval before that happens. If the workflow hasn't continued, the conversation shows a notice that it `could not be resumed`, and you should ask Claude to relaunch it. The relaunch has a cost: workflow subagents that were mid-run when you backgrounded the session begin again from the start and spend their tokens a second time.

**It stops.** Work that can't move, such as a running monitor, ends. A backgrounded subagent that owns a monitor ends together with it.

The `Background this session?` dialog guards the last two outcomes. It appears before Claude Code stops work that can't move, so you can confirm first. It also appears when workflow subagents are still running, and it reports how many there are. Choosing `Stay` lets those subagents finish before you background the session.